"Type or talk, whichever is faster" is Anthropic's description of the input choice offered to people using Claude in Microsoft apps: with dictation, they can speak to Claude in a sidebar in place of typing. That sidebar is also the place to bring in context from outside sources, which is the job of connectors. Both features belong to Claude for Microsoft 365, the product that puts Claude in Excel, PowerPoint, Word, and Outlook.